Players of a trivia app complain about the pause before a hint appears. The developer needs to know which Claude model answers soonest, and why her timings vary so much between requests.

Within the current lineup, comparative latency is rated as follows:

| Model | Comparative latency |
| :-- | :-- |
| Claude Fable 5.2 | Moderate |
| Claude Opus 5.6 | Moderate |
| Claude Sonnet 5.6 | Fast |
| Claude Haiku 5.5 | Fastest |

These labels are relative to the four models and are not fixed timings. Actual latency depends on prompt length, output length and thinking effort, where effort is the parameter that steers how much the model thinks.

For short hints, Claude Haiku 5.5 is the fastest option, with Claude Sonnet 5.6 next. To explain the variation she sees, she should compare prompt size, reply size and effort level across her slow and quick requests.